When latency is the problem in an application that uses tools through the Messages API, one technique to study is parallel tool calling. Claude Academy teaches it as a means of bringing latency down. Within the course "Tool use with the Messages API", the relevant lesson sits under "Parallel and streamed tool calls" and is named "Parallel tool calling: Cut the latency".